A radio producer wants a morning briefing that draws on both local conditions and headlines. Her developer, Kofi, has been sending one request that offers a weather lookup and a second that offers a news lookup, then stitching the answers together.

One Claude API request can offer several tools. Every tool definition goes in the same list, which is passed as `tools=tools` to `client.messages.create` in the Anthropic Python SDK. The Claude Cookbook notebook "Extended thinking with tool use" does this for Claude Sonnet 5.5 (`claude-sonnet-5-5`) with a `weather` tool (required string `location`) and a `news` tool (required string `topic`):

```python
tools = [
    {
        "name": "weather",
        "description": "Get current weather information for a location.",
        "input_schema": {
            "type": "object",
            "properties": {
                "location": {
                    "type": "string",
                    "description": "The location to get weather for.",
                }
            },
            "required": ["location"],
        },
    },
    {
        "name": "news",
        "description": "Get latest news headlines for a topic.",
        "input_schema": {
            "type": "object",
            "properties": {
                "topic": {"type": "string", "description": "The topic to get news about."}
            },
            "required": ["topic"],
        },
    },
]
```

With both definitions in one request, Kofi no longer picks the lookup in advance.